**Q: Before I design around Claude Mythos 5.2: how much can I send it, how much comes back, can it look at screenshots, and how current is what it knows?**

Claude Mythos 5.2, which is limited to organizations verified by Anthropic, has a context window of 1M tokens. Its max output is 128K tokens, which is the limit on the synchronous Messages API. Screenshots work as input, because the model accepts both text and images. The output is text.

Two dates describe its knowledge. The reliable knowledge cutoff, meaning the date through which the model's knowledge is most extensive and reliable, is June 2026. The training data cutoff for Claude Mythos 5.2 is also June 2026.